Harvest season pulls a developer into the field all day, away from the tractor-troubleshooting assistant he built on the Claude API. He would like speed experiments to proceed without him, and he needs to come home to the same application files he left.

That is how `/claude-api latency-optimize` behaves when the user is away. The application's files stay as they were. Each change is made and timed in a copy of the project, placed in a temporary directory that the session can already write to. A new branch is not used for this.

Every change comes back as a patch file, including the code written to take the timings. In the evening he can read the patches and apply the ones he wants. His absence does not loosen the rule on spending: billed runs need his yes or a budget he named.